The secretary of a neighborhood gardening club, Ruth, wants members to try a planting-advice app she made with Claude. Few of them are technical, and she dreads explaining how to obtain and paste in secret access codes.

She doesn't have to. Her app is a Claude-powered artifact, meaning something Claude built in the Claude app that interacts with Claude through an API. Anthropic's July 25, 2025 article on these apps says that when someone uses one, they authenticate with their existing Claude account, and no one needs to manage API keys, the credentials normally used for API access. That covers Ruth as well as the members.

In practice, Ruth shares the link to her app, and each member who uses it authenticates with their own Claude account.